**Gathering answers from a colleague who wrote the code**

Ravi is filing the submission for a Claude plugin that his teammate wrote for planning garden layouts. He knows the features well but not the internals, and he'd like to collect what he needs in one message.

The **Data handling** step of a plugin submission to Anthropic's directory, in the developer portal at claude.ai/directory/manage, asks four questions, and each needs an answer:

- whether the plugin reads or stores personal data
- whether it sends data to services other than its declared connectors
- how long it keeps data
- whether it's intended for people under 18

Ravi forwards those four points to his teammate, then fills in the step between **Listing details** and **Compliance**.